Valuations, comparables, cadastre, market metrics, demographics and demand are among the topics that a Spanish real-estate analysis with Fragua Data Spain can involve, as are land developments, senior living, flex living and PBSA. Within the Fragua Data Spain plugin for Claude, guidance for analyses across these areas comes from a skill named fragua-data-spain-governance, which is included alongside the get-started skill.